**Configuration review: a proposed scope list for the local Microsoft 365 connector**

*Proposal.* The `managedMcpServers` entry for Claude Desktop's local Microsoft 365 connector currently has no `scope` field. The author wants dates handled in local time and wants Teams chat access removed, and proposes listing these scopes:

```text
Mail.Read
Calendars.Read
MailboxSetings.Read
```

*Comment 1: misspelled name.* The third scope should be `MailboxSettings.Read`, the optional scope that reads the user's mailbox time zone so that dates in requests follow local time and not UTC. As written, the name is unrecognized. The whole entry would be rejected at configuration load, the connector would not appear, and the app's main log would show an error listing the valid names.

*Comment 2: more is dropped than intended.* Without `scope`, the connector requests `User.Read`, `Mail.Read`, `Mail.Read.Shared`, `Calendars.Read`, `Calendars.Read.Shared`, `Files.Read.All`, `Sites.Read.All`, `Chat.Read`, `OnlineMeetings.Read`, and `offline_access`. A listed set replaces that one, apart from `User.Read` and `offline_access`. To drop only `Chat.Read`, list:

```text
Mail.Read
Mail.Read.Shared
Calendars.Read
Calendars.Read.Shared
Files.Read.All
Sites.Read.All
OnlineMeetings.Read
MailboxSettings.Read
```

`MailboxSettings.Read` must be consented on the app registration as well.

*Comment 3: omitting a scope does not revoke it.* Leaving out `Chat.Read` reduces what the connector asks for at the next sign-in. Microsoft Entra still issues tokens that carry every scope previously consented for the app, whatever is requested. To take the access away, open **Enterprise applications** in the Microsoft Entra admin center, open the connector's app, and remove the consent under **Permissions**.